**Unprompted sampling or elicitation from an MCP server**

A Model Context Protocol (MCP) server that wakes on a timer and sends `sampling/createMessage`, `elicitation/create` or `roots/list` over its own stream, with no client request behind it, uses a pattern that is not supported. Future transports have no obligation to carry such traffic. The prohibition, written as MUST NOT, comes from SEP-2260, the Final proposal created 2026-02-16. The current MCP specification and its changelog remain authoritative for anything changed since.